**Counting the server tools**

*How many of Claude's tools does Anthropic host, and which are they? I only know about web search.*

Six entries make up the server tool group on Claude Platform: web search, web fetch, code execution, advisor, tool search, and the MCP (Model Context Protocol) connector. A server tool runs on Anthropic's infrastructure, so your application contains no handler code for it. In Python, enabling web search takes one entry in `tools`:

```python
client = anthropic.Anthropic()
response = client.messages.create(
    model="claude-opus-5-6",
    max_tokens=4096,
    tools=[{"type": "web_search_20260209", "name": "web_search"}],
    messages=[{"role": "user", "content": "What is the latest on the Mars rover?"}],
)
```

You normally see the results directly. The exception is when Claude calls a server tool in the same group of parallel tool calls as one of your client tools, meaning tools that your application runs.